To ground protection in a customer's own data and access, Cyera points its product at three things the organization already has: its repositories, its prompts and its workstations. This is the reasoning given in Cyera's Claude Marketplace listing for how Cyera Agent Guardian, its active control layer for Claude environments, is run.